**My Inference hooks server compared every `label_id` against our blocked GUIDs and none matched. Can I record that spreadsheet as free of our labels?**

No, a missing match doesn't prove that. In Inference hooks file checks (beta, for Claude Enterprise organizations), a `found` value in `sensitivity_labels.type` comes with a `labels` list of Microsoft Purview labels, and that list can be incomplete or even empty. The spreadsheet may carry one of your labels that the list doesn't show.

Handle the empty case explicitly: when `labels` has no entries, your AI security server should apply whatever policy you have for unlabeled files. Finding no label shouldn't be the only reason a file is allowed.